**One Claude response stopped with `tool_use`. It has a call to my slow indexing tool, a wait call, and a server tool call with no result yet. What goes in my reply?**

Send a single `user` message that answers the response's `tool_use` blocks. For the indexing tool, the first result can be a running result, which reports that the work is still in progress. If earlier async calls have produced output, their late results can travel in that same message. The wait call is the part to handle differently: don't hold it while a server tool or MCP connector call is unfinished. The Messages API runs that pending call when your request arrives, and until then your message may contain only `tool_result` blocks, with no user text.